The operations lead at a design agency is reading a list of organization-wide permissions for a role and finds three quite different styles of value mixed together. She wants to know how to sort them. In the Anthropic Terraform provider's `anthropic_rbac_role_permissions` data source (public beta), the `action` of an `organization` grant falls into one of three groups.

The first group is product-feature entitlements, which name a feature, for example `chat`. The second is admin-panel permission entitlements, which follow the pattern `permission_*`. The third is blanket capability-access modes, of which there are two: `capability_access_all` and `capability_access_all_ga`. A blanket mode grants many product-feature entitlements through one row. These three groups describe rows whose `resource` is of the `organization` kind; connector grants use a different set of actions.